**Lots of C# `Type = ...` lines break under `Anthropic.Models.Beta` in v13. One cause?**

*Sessions, vaults, environments, all over.*

Yes. In the Claude C# SDK v12, a `required` property with one possible value had a single-member enum such as `BetaManagedAgentsTextBlockType.Text`. In v13 (API version `2026-10-21`) it is a `JsonElement` that the constructor fills in. Nearly all are the `Type` property of classes under `Agents`, `DeploymentRuns`, `Deployments`, `Dreams`, `Environments`, `MemoryStores`, `Sessions`, `UserProfiles`, and `Vaults`. Remove the assignment:

```csharp
// Before
new BetaManagedAgentsTextBlock
{
    Type = BetaManagedAgentsTextBlockType.Text,
    Text = "Hello Claude!",
};

// After
new BetaManagedAgentsTextBlock { Text = "Hello Claude!" };
```